A documentation editor who never writes code rewrote a few paragraphs of a setup guide and wonders whether prose edits like hers would fall under the legal terms posted in Anthropic's playground repository, or only new programs.

The claude-code-playground Individual Contributor License Agreement (CLA) v2.2 reaches further than new code. It defines a "Contribution" as any original work of authorship, including any modifications or additions to an existing work, that the contributor intentionally submits to Anthropic, PBC for inclusion in, or documentation of, any product the company owns or manages. Those products are called the "Work." Edits to existing text and documentation both fit, provided they are original authorship and are submitted intentionally for that purpose. The repository's README notes that outside contributions are not accepted yet.